# How to Configure MCP Servers, Pipelines and Permissions for a Team

These steps follow the configuration tips in the claude-automation-recommender skill, which ships in the claude-code-setup plugin of anthropics/claude-plugins-official and recommends Claude Code automations for a codebase.

**1. Decide whether an MCP server is warranted.** MCP servers are external tool integrations. The skill recommends them when a project needs to integrate external services (databases, APIs), look up library or SDK documentation, automate or test in a browser, connect team tools (GitHub, Linear, Slack), or manage cloud infrastructure.

**2. Install the prerequisites.** The skill lists the GitHub CLI (`gh`), which enables native GitHub operations, and the Puppeteer/Playwright CLI for browser MCP servers.

**3. Share the configuration.** Check `.mcp.json` into the repo so that the entire team gets the same MCP servers. To identify configuration issues, use the `--mcp-debug` flag.

**4. Run Claude headless in automated pipelines.** The skill's headless mode examples use `claude -p`, one for a pre-commit hook and one for a CI pipeline with structured output:

```bash
# Pre-commit hook example
claude -p "fix lint errors in src/" --allowedTools Edit,Write

# CI pipeline with structured output
claude -p "<prompt>" --output-format stream-json | your_command
```

**5. Set permissions for hooks.** Hooks are automatic actions on tool events. Their allowed tools are configured in `.claude/settings.json`, in the `allow` list under `permissions`, as in the skill's example:

```json
{
  "permissions": {
    "allow": ["Edit", "Write", "Bash(npm test:*)", "Bash(git commit:*)"]
  }
}
```